**I've got a pile of old conversations in Claude that really belong with one of my projects. Is there any way to get them in there, and would my plan allow it?**

Yes, if you are on a Pro, Max, or Ultra plan. Anthropic's Claude changelog announced the capability on Dec 14, 2026, in an entry titled "Move chats into projects," and marked it as a beta. The entry reads: "You can now move your own chats into your private projects, in beta on Pro, Max, and Ultra plans." Two conditions sit in that sentence besides the plan. The chats being moved are your own chats, and the destination is one of your private projects.